**Q: Writing MCP requests by hand. What metadata goes on each one?**

In Model Context Protocol (MCP) version `2026-07-28`, every request carries a `_meta` object inside `params`. Two fields in it are always present: `io.modelcontextprotocol/protocolVersion`, the version that the client is speaking, and `io.modelcontextprotocol/clientCapabilities`, the features that the client supports. Clients should also identify themselves with `io.modelcontextprotocol/clientInfo`, which has a `name` and a `version`, unless they are configured not to.

```json
"params": {
  "_meta": {
    "io.modelcontextprotocol/protocolVersion": "2026-07-28",
    "io.modelcontextprotocol/clientInfo": {
      "name": "example-client",
      "version": "1.0.0"
    },
    "io.modelcontextprotocol/clientCapabilities": {
      "elicitation": {}
    }
  }
}
```

The metadata repeats on each request because MCP is stateless: servers infer nothing from previous requests and process each one on its own.